Diego builds internal dashboards and wants a timeline of each Claude Code session: when a helper agent began, when it finished, where its transcript is, and which tool result belongs to which tool call. So far he has been guessing from timestamps.

Claude Code's hooks, which attach custom logic to events, gained the data he needs in two releases. Version 2.0.42 (November 15, 2025) added the `agent_id` and `agent_transcript_path` fields to `SubagentStop` hooks, so his logger can record which subagent stopped and the path to its transcript. Version 2.0.43 (November 18, 2025) added the `SubagentStart` hook event, which gives him the beginning of the timeline. That release also added a `tool_use_id` field to the `PreToolUseHookInput` and `PostToolUseHookInput` types, an identifier he can log both before and after a tool runs. Diego needs 2.0.43 or later for the full set.